**Q: I've written a `getWeather` tool in Java. How do I register it so that the SDK runs it whenever Claude asks?**

Add it with `.addTool(getWeather)` on the `MessageCreateParams` builder, alongside the model, token limit and user message. That object then goes into `ToolRunnerCreateParams` through `.initialMessageParams(...)`, and the result is passed to `client.beta().messages().toolRunner(...)`:

```java
BetaToolRunner runner = client.beta()
    .messages()
    .toolRunner(ToolRunnerCreateParams.builder()
        .initialMessageParams(MessageCreateParams.builder()
            .model(Model.CLAUDE_OPUS_5_6)
            .maxTokens(1024)
            .addUserMessage("Should I pack an umbrella for Chicago?")
            .addTool(getWeather)
            .build())
        .maxIterations(10L)
        .build());
```

The returned `BetaToolRunner` is the Java SDK's tool runner, a beta feature that runs tools when Claude calls them and manages the conversation state. The loop bound, `.maxIterations(10L)`, sits on the outer builder. Iterate with `for (BetaMessage message : runner)`.